A designer who recently moved into product work finds long command names hard to remember. He would rather ask for analytics help in ordinary sentences and wants to know what to type.

The listing for Product Tracking Skills, a product analytics instrumentation plugin in the Claude plugin marketplace, suggests trying prompts like these five:

```
model this product for tracking
audit our current analytics
design a tracking plan for our app
generate Segment implementation code from our tracking plan
what tracking does this new feature need?
```

The prompts range from modeling the product and auditing existing analytics to designing a plan, generating code for Segment (one of the 25+ analytics platforms that the listing says are covered) and handling a new feature. The resulting artifacts are stored in a .telemetry/ directory.